The founder of a small language-tutoring app runs lessons as video sessions inside her own product, built on Zoom's developer tools. She wants RTMS working with those sessions and needs to know which credentials that takes.

Her case is Video SDK RTMS mode, and the RTMS reference in the partner-built Zoom plugin for Claude (anthropics/knowledge-work-plugins) lists two required variables for it. `ZOOM_VIDEO_SDK_KEY` is used for RTMS with Video SDK sessions. `ZOOM_VIDEO_SDK_SECRET` is used for Video SDK session authentication and signing.

Both values come from Zoom Marketplace, under the Video SDK app credentials:

```
ZOOM_VIDEO_SDK_KEY=your_video_sdk_key
ZOOM_VIDEO_SDK_SECRET=your_video_sdk_secret
```

The same reference advises picking one credential mode per deployment, so this deployment uses Video SDK credentials rather than OAuth ones.